# Worked example: a `roots/list` exchange over two repositories

A developer keeps a frontend and a backend repository and connects a Model Context Protocol (MCP) server that should operate on both. Roots are the MCP feature that lets a server ask for specific directories or files to operate on, and a set of repositories is a common case. The feature is deprecated as of protocol version 2026-07-28, which is the version whose message shapes appear below.

## The server asks

The direction matters: `roots/list` travels from the server to the client. Its type is `ListRootsRequest`, and it asks the client for a list of root URIs.

```json
{
  "id": "list-roots-example",
  "method": "roots/list"
}
```

No `params` appear in this request, and none are needed. The `params` object is optional, and the only member it defines is an optional `_meta`.

## The client answers

The client returns a `ListRootsResult`. Its single field, `roots`, is an array of `Root` objects, each standing for a root directory or file that the server can operate on.

```json
{
  "roots": [
    {
      "uri": "file:///home/user/repos/frontend",
      "name": "Frontend Repository"
    },
    {
      "uri": "file:///home/user/repos/backend",
      "name": "Backend Repository"
    }
  ]
}
```

## Reading the result

The server now has one URI per repository. Both begin with `file://`, as version 2026-07-28 demands of every root `uri`. Future protocol versions may relax that restriction to allow other URI schemes, but in this version an `https://` address for a hosted copy of a repository isn't a valid root.